An audiovisual technician is writing an integration that needs the dialing address for a video meeting, complete with its passcode. He checks the general meeting read and write permissions and does not find that call listed under them.

Zoom gives it dedicated classic OAuth scopes, meaning separate permissions that an app requests. The scopes reference in the Zoom plugin for Claude, based on Zoom's developer documentation, lists `meeting:write:sip_dialing` and `meeting:write:admin:sip_dialing`. Both carry the description "Get CRC dial string with passcode", and each is associated with one API, Get a meeting SIP URI with passcode. The names begin with `meeting:write` even though the call retrieves a value. In the admin variant, `admin` comes before `sip_dialing`, so the technician should copy the chosen name exactly into the app's scope list.